**Delta, the plateau threshold**

Delta is the improvement threshold in the "until plateau" stopping rule of the `/claude-api hillclimb` workflow: rounds where the target metric gains less than delta count toward a plateau. Its value must sit above the eval's noise floor, the run-to-run variation measured before the loop starts. A stopping threshold finer than the eval can resolve never fires honestly, so delta is set from that measurement.